**How large is a session file, and why is the size sometimes missing?**

The byte size of a session's file is available from the TypeScript Agent SDK only when the session uses local JSONL storage. For any other case the value is `undefined`. The property that carries it is `fileSize` on `SDKSessionInfo`, the record describing one past session. A total computed over `listSessions()` results needs a fallback for entries that have no size:

```typescript
import { listSessions } from "@anthropic-ai/claude-agent-sdk";

const sessions = await listSessions({ dir: "/path/to/project" });
const totalBytes = sessions.reduce((sum, s) => sum + (s.fileSize ?? 0), 0);
```